**Review comments on a team's Claude Code onboarding notes**

A team's internal notes predated the August 2026 releases. A reviewer flagged four lines.

> "Every plugin install needs git or npm."

Outdated. Claude Code 2.1.224 (August 7, 2026) added the `archive` plugin source, which fetched a plugin as a zip over HTTPS with neither git nor npm. Please mention that SHA-256 pinning was offered as an option.

> "Our skills synced from claude.ai run `!` commands, pull in `@` files, and override local commands of the same name."

None of that held after 2.1.228 (August 11, 2026). On your machine, the body of a synced skill stopped running `!` commands and expanding `@` files. Synced skills also stopped shadowing local commands or MCP prompts, and their descriptions were sanitized and labeled.

> "The Write tool always requires a read before it overwrites an existing file."

Only partly true. Version 2.1.228 changed Write to follow the Edit tool's rules, so newer models could overwrite an existing file they hadn't read in the current session. The read-first requirement stayed for older models.

> "Sharing a transcript from the feedback survey never includes `CLAUDE.md` instructions."

Incorrect since 2.1.224. With the user's consent, the share also uploaded the last request's system prompt, which includes `CLAUDE.md` instructions, along with tool definitions and model parameters. Secret redaction continued as before, and an oversized share dropped these fields first.